Eighty percent of civil litigants appear in court without an attorney, according to a plugin listing in the Claude marketplace on claude.com. These self-represented litigants are the people to whom the listed plugin says it provides legal guidance. The 80% share and the stated purpose both come from the listing for Courtroom5.